**The context window stop reason in the `ant` CLI**

*Question:* Is there a stop reason for going past the model's context window? I need the exact string for my script, plus the `ant` version that added it.

*Answer:* There is. Anthropic's `ant` CLI (anthropics/anthropic-cli) added it as a new API stop reason in version 1.20.0, released on 2026-07-23. A stop reason is the value that says why a response ended, and this one is spelled in snake_case:

```
model_context_window_exceeded
```

Match that string exactly in your script. Version 1.19.0, released the day before on 2026-07-22, precedes the addition, so 1.20.0 is the first `ant` release to list `model_context_window_exceeded`.